# How to Fetch a Compliance Role from the Command Line

This procedure uses curl to call Get Compliance Role, the Claude API endpoint that returns one role of an organization.

**1. Set three shell variables.** Put the organization UUID in `ORG_UUID`, the role's ID in `ROLE_ID`, and your compliance API key in `ANTHROPIC_COMPLIANCE_API_KEY`.

**2. Send the request.**

```bash
curl https://api.anthropic.com/v1/compliance/organizations/$ORG_UUID/roles/$ROLE_ID \
    -H 'anthropic-version: 2026-10-21' \
    -H "Authorization: Bearer $ANTHROPIC_COMPLIANCE_API_KEY"
```

**3. Check the headers.** The endpoint defines two string headers. One is `anthropic-version`, set here to `2026-10-21`. The other is `x-api-key`, which is optional. The command above leaves `x-api-key` out and follows Anthropic's own example for this endpoint, which passes the compliance API key as a bearer token, that is, after the word `Bearer` in the `Authorization` header. Keep the double quotes around that header so that the shell expands the variable. Single quotes are fine for the version header because it holds no variable.

**4. Read the result.** A successful call returns status 200 with a JSON body. Anthropic's sample response looks like this:

```json
{
  "id": "rbac_role_01SGBg3kEnZrdsVR2QmyJbvD",
  "created_at": "2025-03-12T18:22:41.123456Z",
  "description": "Full administrative access to organization settings and members",
  "name": "Organization Admin",
  "updated_at": "2025-03-14T09:05:17.456789Z"
}
```

In this sample the role is called "Organization Admin", and its description says that it has full administrative access to organization settings and members. Your own output will show the name and description of whichever role you requested.